`curl: (23)` during the apt signing key download on Linux, whether for Claude Code packages or for the desktop app, means curl couldn't write the key file. Copy the download command again from the install steps you are following, and keep its `sudo`. If the folder in that command's key path doesn't exist, create it by running `sudo install -d -m 0755` followed by the folder's path:

```bash
sudo install -d -m 0755 /path/to/key-folder
```

Here `/path/to/key-folder` is a placeholder for the folder in your command's key path.